Adding up four cost-cutting ideas for a veterinary-clinic scheduling assistant gives its developer a total of 130% of the monthly Claude API bill. Two of the ideas concern the same thing: a long breed-care reference pasted into every request, which he could either keep at a cheaper repeat price or drop.

Prompt caching and input hygiene both claim those tokens, so their savings ceilings are mutually exclusive: a deleted document cannot also be cached. The fix has three steps. First, compute each lever's ceiling unconditionally, as though no other change were made. Second, rank the levers by that ceiling. Third, go down the list and deflate each ceiling for its overlap with the levers above it. If deleting the reference ranks higher, the caching ceiling loses those tokens. After deflation, the shortlist can never sum past the bill.